A team runs a game-modding helper in which Claude adjusts item statistics in long configuration files. Their workaround asks Claude to reprint the whole file and then overwrites the original, even when a single value changes.

Targeted edits are the job of the `str_replace` command in the Claude API's text editor tool, `str_replace_based_edit_tool`. The command swaps one specific string in a file for a new string, which suits precise changes. It takes four parameters: `command`, which must be `str_replace`; `path`, the file to modify; `old_str`, the text being replaced; and `new_str`, the text that goes in its place.

Claude's request carries an `input` like this:

```json
{
  "command": "str_replace",
  "path": "items.cfg",
  "old_str": "sword_damage = 12",
  "new_str": "sword_damage = 15"
}
```

The application extracts those values, performs the replacement in the file and returns the result to Claude. `old_str` must match the file's text exactly.